A university lecturer is planning two sessions on systems that combine several language model calls. He wants an existing way to split the material, so that one session covers the foundations and the other covers the more elaborate designs.

The Building Effective Agents Cookbook, in the `patterns/agents` folder of the GitHub repository anthropics/claude-cookbooks, makes such a division. It sorts its agent workflows into two categories, named Basic Building Blocks and Advanced Workflows. The first category holds Prompt Chaining, Routing and Multi-LLM Parallelization. The second holds Orchestrator-Subagents and Evaluator-Optimizer. He can assign one category to each session. Because the cookbook is the reference implementation for the blog post "Building Effective Agents" by Erik Schluntz and Barry Zhang, that post can serve as the reading for both.